**Are the last two numbers in Claude's box width and height?**

*Claude gave me `[120, 300, 480, 520]` and I drew a rectangle 480 wide and 520 tall. Way too big.*

If you requested `[x1, y1, x2, y2]`, both pairs are corners. `(120, 300)` is the top-left corner and `(480, 520)` is the bottom-right. All four values are measured from `(0, 0)` at the image's top-left, with x increasing to the right and y increasing downward. Subtract to get the size, as in this Python snippet:

```python
x1, y1, x2, y2 = [120, 300, 480, 520]
width, height = x2 - x1, y2 - y1  # 360, 220
```

Spell the convention out in your prompt, and remember that the pixels belong to the image Claude processed after any resizing.